Social captions in canva-creator, a skill in Anthropic's small-business plugin, follow a fixed order: a hook, then one product benefit, then a call to action (CTA), then 3-5 hashtags ("not 30"). The voice matches the tone markers in the owner's content brief, so a brief that says "casual and friendly" should not yield corporate copy. Claude is told to skip filler such as "Exciting news!" or "We're thrilled to announce" and to open with the value.